**Q: I'm new to this. Is Claude at TELUS just a coding helper, or do non-engineers use it as well?**

Both groups use it. Anthropic's customer story describes TELUS's Claude implementation as having two dimensions.

The first is software development, where developers use Claude through tools such as GitHub Copilot, Cline and Claude Code. The second reaches every department: team members create custom AI solutions tailored to their specific needs through Fuel iX, the proprietary generative AI platform that TELUS built.

The solutions in that second group cover ordinary business needs. The story's examples include tools for accessing HR policies, real-time translation, brand guidelines and conversation coaches. In total, it reported more than 13,000 custom AI solutions created by TELUS team members.